**Four mistakes when scripting against Claude Enterprise custom roles**

Custom roles in a Claude Enterprise (claude.ai) organization are exposed through the Admin API's `rbac_roles` endpoints, which Claude Console organizations do not have. These errors are easy to make in a first script.

*Planning to create or edit roles in code.* The API only reads custom roles. A role is either defined in claude.ai organization settings (claude.ai/admin-settings) or provisioned by Anthropic.

*Asking for the wrong scope.* Role reads take `read:members`, and an organization-level Enterprise Admin API key is enough. The catalog that comes back holds that organization's own roles and no others.

*Looking for a `name` field.* Groups have `name`, but a listed `rbac_role` object carries `id`, `display_name`, `created_at` and `updated_at`. The role's name is in `display_name`.

*Saving the name as the key.* When Anthropic provisioned a role, its `display_name` can differ from the label shown in claude.ai, and Anthropic might change it. The `id` is the lasting reference.

The Python SDK calls below avoid all four. The first maps to `GET /v1/organizations/rbac_roles` and shows which ID belongs to which name. The second maps to `GET /v1/organizations/rbac_roles/{rbac_role_id}` and resolves a stored ID to its current name.

```python
client = anthropic.Anthropic()

roles = client.beta.organization.rbac_roles.list(limit=20)
for role in roles:
    print(f"{role.id}: {role.display_name}")

role = client.beta.organization.rbac_roles.retrieve("rbac_role_01CdEfGhIjKlMnOpQrStUv")
print(f"display_name: {role.display_name}")
```

A report built this way keeps `rbac_role_01CdEfGhIjKlMnOpQrStUv` in its database and fetches the name to show readers each time it runs.